An automation engineer at a game studio is writing setup and teardown scripts. His plan has a step that creates a settings record for each Google Cloud project's keys and buckets, and a matching step that deletes it. He can't find a call for either.

Neither operation is available to him. In the Claude API, those settings live in a `BetaGoogleManagedProjectDataControls` object, which holds a Google Cloud project's encryption key and storage bucket settings for Claude on Google Cloud's Agent Platform, with keys and buckets set for each region. An organization has one such object for each Google Cloud project that it has proved it owns. It can read and update the object but cannot create or delete it.

His scripts should update instead, using the beta endpoint Update Google-Managed Project Data Controls, `POST /v1/organizations/providers/google/projects/{project_number}/data_controls`, which returns the object. For teardown, he sends `type: "disabled"` for `cmek` and `storage`.